**Q: Did Anthropic ever ship a tool that generates prompts for Claude? When, and where was it?**

Yes. A prompt generator tool was released on May 10, 2024, and it was made available through the Developer Console. That date and location appear in the evaluation set of the Claude Cookbook guide on retrieval augmented generation, published July 2, 2024. The same evaluation set counted the Developer Console with its prompt generator tool as one of two interactive ways to learn Claude's capabilities, the other being the Claude Cookbooks with their interactive Jupyter notebooks. These details describe the tool as of mid-2024.